# Questions and answers about Claude plugins

**Does Claude need a plugin to use a skill and a connector in the same request?**
No. When you ask for something in chat, Cowork, or Claude Code, Claude reads a skill (written instructions holding your steps, format, or checklist) if the request needs it. It calls an MCP connector, a connection to a service's MCP server, which reads and acts in a service you use. A plugin is an optional wrapper that puts the skill and the connector in one package.

**Will a plugin show up in my Cowork tasks?**
Yes, provided it is on your Claude account. A plugin saved to the account loads in Cowork tasks.

**I installed a plugin from the Claude Code command line. Is it on my account now?**
It isn't. Command-line installs in Claude Code aren't added to your account. Plugins added in claude.ai or the Claude desktop app are the ones saved there.

**I built a plugin. Do I have to join a partner program before listing it?**
There is no such prerequisite. Anyone on a paid Claude plan can submit a plugin or a connector to Anthropic's directory without applying to a partner program beforehand. The submission goes to Anthropic's directory for review.

**I'm a member of a Team plan. Can I submit it myself?**
On Team and Enterprise plans, the submission is made by an Owner, so a member who has built a connector or plugin needs an Owner to submit it.